N+1 queries, O(n²) algorithms and memory leaks are the bottlenecks that one subagent template in Anthropic's claude-code-setup plugin is intended to uncover. The subagent, a specialized Claude instance with its own context window, gets Read, Grep, Glob and Bash and runs on sonnet. It is suggested when ORM usage or raw SQL shows database queries, when API endpoints or hot paths show high-traffic code, when a user reports slowness, or when nested loops and recursion indicate complex algorithms. The plugin's claude-automation-recommender skill lists it as performance-analyzer.